**The system prompt as a guide to workflow runs**

The system prompt of a Claude Managed Agents agent (beta) can spell out which jobs deserve a workflow run, the background execution of a program that coordinates many agents, and which jobs don't. A contract-review agent can carry this instruction:

```text
When you're asked to review more than a few contracts, start a workflow run that reads them in parallel and combines the findings. Review one or two contracts yourself, without a run.
```

The prompt guides the choice, but the agent still determines when a run starts. Dynamic workflows must be enabled under the `multiagent_20261001` type, which Amazon Bedrock doesn't offer.